Zocks supplies Claude with context about a financial advisor's clients, such as meeting insights and the goals and concerns captured across interactions. The Zocks listing in the Claude marketplace says that, with access to this context, Claude can analyze client history. It names tax considerations and estate planning signals as results of that analysis, along with other client-specific insights that advisors may want to explore further.